**My pipeline downloads the deliverable the instant it sees `max_iterations_reached`. Any reason that's too early?**

It can be. In Claude Managed Agents (beta), `result: "max_iterations_reached"` on `span.outcome_evaluation_end` means no further grader cycles will run for this outcome. The agent, however, may still run one final revision, and only then does the session go `idle`. Files fetched at the moment of the event could predate that revision, so wait for `idle` before retrieving them.

Because grading has stopped, any final revision goes unscored against your rubric, and the event's `explanation` describes the last graded iteration. The cap itself comes from the optional `max_iterations` field on `user.define_outcome`, which defaults to 3 and has a maximum of 20.